**Why the Java client throws on a mismatched JSON library**

Throwing when the Jackson JSON library is at an incompatible version was a behavior that Anthropic's Java client adopted on March 25, 2025, the day it also started supporting a lower Jackson version. That was release 0.9.0 of the Anthropic Java SDK (anthropic-sdk-java). Detection of binary-incompatible Jackson versions had come earlier, on March 6, 2025, in 0.7.0.